**Design note: scaling a PDF analysis pipeline on the Claude API**

This pipeline processes a large set of financial reports with `claude-opus-5-6`, lets analysts ask follow-up questions about individual reports, and records selected figures. Claude's PDF support works together with three other platform features, and each one maps to a stage.

**Bulk intake uses batches.** The Message Batches API, which groups many message requests into one submission, is the option for handling documents at high volume.

**Follow-up questions use prompt caching.** Analysts query the same report repeatedly, and caching improves performance for that pattern. The marker `"cache_control": {"type": "ephemeral"}` goes on the `document` content block beside `source`, and the question follows in its own `text` block. In Python, with `pdf_data` holding the base64-encoded report:

```python
content = [
    {
        "type": "document",
        "source": {
            "type": "base64",
            "media_type": "application/pdf",
            "data": pdf_data,
        },
        "cache_control": {"type": "ephemeral"},
    },
    {"type": "text", "text": "Which quarter had the highest revenue?"},
]
```

**Recording figures uses tools.** With tool use, Claude can pick specific information out of a document and supply it as the inputs to a tool.

**Budgeting.** PDFs carry no extra fee and are charged at standard API pricing, so the budget is a question of tokens. Those depend on each report's page count and extracted text. The team will run token counting on representative reports to estimate their costs before launch.